A web developer is puzzled: her agent's requests to a subdomain get the secret, but requests to the bare domain don't. She lists the vault's credentials with `anthropic_beta_vault_credentials`, a data source in the Anthropic Terraform provider (public beta), and reads `items.auth.environment_variable.networking.limited.allowed_hosts`, the destination hosts of the outbound requests that the credential's secret is substituted into. Its only entry is a wildcard of the form `*.example.com`. The matching rule explains what she sees. An entry matches the request host exactly, and an entry such as `*.example.com` matches any subdomain of `example.com` but not `example.com` itself. With only the wildcard in the list, the bare domain has no matching entry; an entry of exactly `example.com` is what would match it.